**Why regulatory feeds get filtered in claude-for-legal**

Unfiltered regulatory feeds are noise, according to one skill in Anthropic's claude-for-legal repository, and so it treats filtering by materiality as the value it provides. That filtering is meant to apply when the scheduled agent runs and when someone asks for a "regulatory update", says "what's new" or says "check the feeds". The same skill also handles a regulatory development pasted in by hand for classification and diff. It is called `reg-feed-watcher`, and it sits in the regulatory-legal plugin.